"After every 3 tool calls, summarize progress" is scaffolding, meaning prompt text added to force interim status messages out of an agent. Try deleting it and see what the agent reports unprompted. Should those messages miss your use case in length or contents, write an explicit description of the updates you want and include examples in the prompt. This advice applies to Claude Opus 4.8, whose user-facing progress updates are more regular and of higher quality throughout long agentic traces.